**Q: How often will Claude Code finish its current step after I run out of session usage? Is it the same on Pro, Max, and Ultra?**

It varies by plan. That behavior is the wrap-up allowance, a small, capped amount of usage that lets Claude Code finish an in-progress step when the five-hour session limit is reached.

- **Pro:** up to once per weekly usage period.
- **Max:** it can apply each time you reach a five-hour session limit, within your weekly limit.
- **Ultra, verified:** it doesn't apply, since these accounts have no five-hour limit.
- **Ultra with a temporary limit:** it works as it does on Max until that limit is removed.

The usage counts toward your weekly limit, and because the feature is rolling out gradually, your account may not have it yet.